An internal onboarding bot should read the company handbook at `docs.example.com`. Its developer put that host in the `web_fetch` entry's `allowed_domains`, set the environment's `allowed_hosts` to `["example.com"]`, and assumed the parent domain covered everything beneath it. Creating a session returns a 400 error. The bot uses Claude Managed Agents (beta header `managed-agents-2026-04-01`) in a cloud environment with `limited` networking, where each enabled web tool's allowed entries must be within `allowed_hosts`.

The two lists follow different matching rules. An entry in a web tool's domain list includes its subdomains. An `allowed_hosts` entry stands for exactly one host, unless it begins with `*.`.

| `allowed_hosts` | Is tool entry `docs.example.com` within it? |
| --- | --- |
| `["example.com"]` | No |
| `["docs.example.com"]` | Yes |
| `["*.example.com"]` | Yes |

Switching to either of the last two values resolves the mismatch.